Claude Fable 5.2 has a base price of $8 per million input tokens and $40 per million output tokens. It offers a context window of 1M tokens and a max output of 128K tokens on the synchronous Messages API. Its thinking is adaptive and always on, so the model decides how much to think, steered by the effort parameter, which defaults to `high` on the Claude API. The reliable knowledge cutoff of Claude Fable 5.2 is Jun 2026.